Luis writes grant applications for a conservation charity and already gets decent drafts from a chat window. A colleague suggests building a hosted agent, and he asks what it would do that a chat doesn't.

The design notes in cma-primitives.md, written for the launch-your-agent skill, argue that the payoff of Claude Managed Agents is Outcomes plus Memory. Outcomes give the agent a self-grading stop condition, which the notes describe as both the safety rail and the quality loop. The work is graded against a rubric, and `max_iterations` bounds the loop, with a default of 3 and a maximum of 20.

Memory is the second half. In the notes' words, a memory store "is what makes run #10 smarter than run #1." They call it a strong candidate for the headline differentiator versus a chat, which is the authors' design argument.